The resolution check asks whether an eval can detect the change you care about in a Claude API prompt, model or configuration, and it is scheduled twice. Run it before the first full pass over the case set, then repeat it before round 1 of a hillclimb (the rounds of edits steered by eval scores). The timing is about cost: finding out that the eval is too coarse only after several paid rounds is the expensive way to learn it.